**My routing prompt is just the ticket text plus "pick a category." Should I be telling Claude what its job is first?**

Anthropic's example ticket routing prompt does, and a clearly defined role is one of its key components. It opens by casting Claude as a classification system:

```
You will be acting as a customer support ticket classification system. Your task is to analyze customer support requests and output the appropriate classification intent for each request, along with a one-sentence summary of the request.
```

After presenting the ticket, it describes how that system should work:

```
Please carefully analyze the above request to determine the customer's core intent and needs. Consider what the customer is asking for or has concerns about.
```

Together, these lines establish what Claude is acting as and direct it toward the customer's core intent and needs.